**Checking three common claims about Anthropic and government data requests**

Short descriptions of Anthropic's policy on governmental requests for user information often lose a qualifier. The three claims below each need a correction.

**Claim: "Anthropic answers any request, whatever its scope."** This is wrong. Anthropic may reject a government request for user information if the request is overly broad or vague. The opposite claim, that such requests are always rejected, overstates the policy too, since rejection is something Anthropic may do.

**Claim: "In an emergency, Anthropic skips legal process."** This leaves out the conditions. Anthropic's usual rule is to disclose customer or end-user information only in accordance with valid legal process, and the emergency exception is narrow. It applies when Anthropic believes an emergency may result in imminent physical harm or death and when supplying the information without delay may avert that emergency. Both parts are required, so an accurate version names the imminent physical danger and also the possibility that prompt disclosure averts it.

**Claim: "Anthropic always sends the government to the customer."** This is too wide in two ways. The practice of asking the requester to contact the customer in the first instance is stated for data sought on an API customer or an enterprise customer. It is also what Anthropic will generally do, which is weaker than always. A correct wording is that, for API and enterprise customers, Anthropic will generally ask the requesting government to approach that customer first.